A meal-kit company records production conversations, reasoning included, and replays them in a load-testing setup that runs under a separate, unlinked account. After the move to Claude Sonnet 5.5 every replay still succeeds, so the team assumes that the model sees identical input.

It does not. As of September 28, 2026, thinking blocks produced by Claude Sonnet 5.5, the content blocks that hold its reasoning, worked only in the account that produced them or in an account linked to it. When another account sent one, the API dropped the block before the model saw it, and the request succeeded. A passing replay therefore says nothing about whether the reasoning arrived.

For a faithful replay, the team should run it from the producing account or a linked one. Recordings from earlier models were not affected by this account restriction.